**Q: I'm new to this space. There were already lots of AI tools around, so why did ChatPlace think creators still weren't being served?**

One reason ChatPlace's team gave was access. In Anthropic's case study, the team felt that AI tools which could theoretically help a solo Instagram creator required extensive prompt engineering, the craft of writing instructions that get good results from a model. Most creators didn't have time to develop that skill. Describing the coaches, nutritionists and beauty bloggers that ChatPlace serves, CEO Ilia Pankratov said, "Few people understand how to do this well." The team counted access as the second of two failures of AI for creators; the first was voice, with responses that audiences read as robotic.